**Q: Which hooks run before and after a tool call? I want to stop bad shell commands, record file edits and catch errors.**

The Claude Agent SDK has three hook events for this, and all three work in both Python and TypeScript. A hook is a callback function that the SDK runs when its event occurs.

`PreToolUse` fires when a tool call is requested. It can block or modify the call, so it is the place to stop dangerous shell commands.

`PostToolUse` fires when a tool call succeeds. Logging file changes to an audit trail is a typical use.

`PostToolUseFailure` fires when tool execution fails, which lets you handle or log tool errors.

Success and failure are separate events, so error handling belongs in `PostToolUseFailure` and not in `PostToolUse`.